The `/status` command, run inside Claude Code in a terminal, shows a list of setting sources. Administrators use it to confirm that managed settings, the policy an organization delivers to its machines, loaded on a given machine. The entry to look for is `Enterprise managed settings`. When that entry is absent from the list, the managed source didn't load.

```
/status
```